# Reference card: two list calls and one delete for session files

Claude Managed Agents (beta) has two "list" operations that are easy to confuse. Listing *resources* shows what is attached to a session. Listing *files* queries the Files API, filtered to one session. Deleting a resource removes a file from the session.

**HTTP endpoints**

- List resources: `GET /v1/sessions/{session_id}/resources`
- Remove a file: `DELETE /v1/sessions/{session_id}/resources/{resource_id}`
- List session files: `GET /v1/files` with `scope_id`

**SDK and CLI names**

| Language | List resources | Delete resource | List files |
|---|---|---|---|
| Python, TypeScript, Ruby | `client.beta.sessions.resources.list()` | `client.beta.sessions.resources.delete()` | `client.beta.files.list()` |
| Go, C# | `client.Beta.Sessions.Resources.List()` | `client.Beta.Sessions.Resources.Delete()` | `client.Beta.Files.List()` |
| Java, Rust | `client.beta().sessions().resources().list()` | `client.beta().sessions().resources().delete()` | `client.beta().files().list()` |
| PHP | `$client->beta->sessions->resources->list()` | `$client->beta->sessions->resources->delete()` | `$client->beta->files->list()` |
| CLI | `ant beta:sessions:resources list` | `ant beta:sessions:resources delete` | `ant beta:files list` |

**Which ID goes where**

A session ID looks like `sesn_abc123` and is the value of the `scope_id` filter. A resource ID looks like `sesrsc_01ABC...` and names the item to delete from a session. A file ID looks like `file_abc123` and belongs in a resource's `file_id` field and in download calls.

**Two details to remember**

The `scope_id` filter works only with the `managed-agents-2026-04-01` beta header, which you pass explicitly. In Python that means adding `betas=["managed-agents-2026-04-01"]` to the call.

The Python delete method takes the resource ID first and the session as a keyword argument:

```python
client.beta.sessions.resources.delete(resource.id, session_id=session.id)
```